An outdoor event coordinator asks her developer for an agent that reports rain chances. The forecast length must stay between 1 and 24 hours, and it should be fine to leave it unstated. The developer works in Python and finds that a plain mapping of names to types expresses neither wish.

The `@tool` decorator in the Python Claude Agent SDK, which defines a custom tool that Claude can call, accepts a full JSON Schema dict for ranges and optional fields. He passes this as the input schema:

```python
{
    "type": "object",
    "properties": {
        "latitude": {"type": "number"},
        "longitude": {"type": "number"},
        "hours": {
            "type": "integer",
            "minimum": 1,
            "maximum": 24,
            "description": "How many hours of forecast to return",
        },
    },
    "required": ["latitude", "longitude"],
}
```

`minimum` and `maximum` set the range. Because `required` names only the coordinates, Claude can omit `hours`, and the handler supplies a default with `args.get("hours", 12)`.